A published artifact page falls outside Anthropic's Business Associate Agreement (BAA) for Claude Enterprise. So does an artifact in Claude Code (local mode) or Cowork (local mode), the sessions that run on a member's own computer, and an organization having access to them changes nothing about that. For a HIPAA-ready organization whose Primary Owner accepted a BAA version after December 2, 2025, the artifacts treated as Eligible Services are artifacts in chat only.